The lead of a small data team spent weeks tuning the notes that Claude Code reads about her pipeline repository. She wants them reviewed but worries that an automated pass will rewrite them before she sees anything.

The claude-md-improver skill, from the CLAUDE.md Management plugin in anthropics/claude-plugins-official, can write to CLAUDE.md files, the project context files for Claude Code. Its five-phase workflow places her review ahead of any write:

1. Discovery
2. Quality Assessment
3. Quality Report Output
4. Targeted Updates
5. Apply Updates

Phase 3 instructs Claude: "ALWAYS output the quality report BEFORE making any updates." Phase 4 tells Claude to ask the user for confirmation before updating, once the report is out. Changes reach the files in Phase 5, after approval. Under these instructions, she reads the report and the proposed changes first and then decides whether they go in.